**A streamed tool call from Claude Sonnet 5.6 never closed, and then an `error` event arrived. The arguments look mostly complete. Can I execute it anyway?**

No. A tool call that has no `content_block_stop` event is unfinished, so discard it: don't run it, and don't send it back in the conversation. A stream in that state can end with an `error` event, as yours did.

Streaming structured outputs or strict tool use from Claude Sonnet 5.6 calls for one other change. Output comes in larger pieces, and as much as 30 seconds can pass between events. Raise any short idle timeout so that it tolerates a gap of that length.